**Keeping tools available across turns in a Ruby MCP client**

For Claude to chain several tool calls on one query, the tool list has to accompany every request, including the follow-ups that carry tool results. The Ruby MCP (Model Context Protocol) client tutorial routes both the initial and the later requests through one method, which calls `anthropic_client.messages.create(model: ANTHROPIC_MODEL, max_tokens: MAX_TOKENS, messages: messages, tools: tools)`. That method is the private helper `chat`.

```ruby
# Initial call
response = chat(messages, available_tools)

# After appending tool results
messages << { role: "user", content: tool_results }
response = chat(messages, available_tools)
```